**Parametric memory**

Parametric memory is the built-in knowledge of a language model such as Claude. The name comes from where it is stored: in the model's weights, also called parameters. Nobody set out to build an encyclopedia. The facts a model can recite emerged as a side-effect of learning to predict text. Parametric memory is better at some things than others, so what a model recalls from it is not always correct.